**Facing a pile of unread mail after a week away**

A school district's facilities manager comes back from leave to hundreds of unread messages. Her habit is to open them one by one and guess which matter.

The Claude for Outlook add-in can triage the inbox for her. She asks "What needs me?", and Claude reads her unread mail and attachments and sorts them into three groups:

- Action items for her, each with a one-line reason.
- Items Claude can handle, for her review.
- Noise that she can archive in one selection.

She might follow up with "Archive all the calendar responses and newsletters".

The add-in is generally available on Pro, Max, Team, and Enterprise plans, not on Free. It requires Exchange Online through Microsoft 365 and triages only her own mailbox. Shared mailboxes and mailboxes opened as a delegate are not supported.